Tidying up after a multi-hour proof attempt, a doctoral student in analysis finds two unfinished files for the same question and no finished one. He asks which he should read first and why both exist.

The `/math-proof:siege` skill, in the math-proof plugin for Claude Code, relaunches an unanswered query once with a fresh worker. If that second worker is also cut off, the query stays "partial". The bookkeeping script keeps both unfinished attempts: the longer one as `DIR/{Q}.partial.md` and the other beside it as `DIR/{Q}.partial.prev.md`. `DIR` is the run directory and `{Q}` is the query's stem. For the query `round2_q3`, the student would see:

```
DIR/round2_q3.partial.md
DIR/round2_q3.partial.prev.md
```

The first is the longer. The skill tells its judge that a partial file gives leads and that nothing in it is established.